Geometric relationships and ratios, trigonometric functions and harmonics, and precise calculations creating unexpected patterns are the techniques proposed when a generative artwork's philosophy concerns mathematical beauty. A philosophy about organic emergence gets a different set: feedback loops and interactions, random processes constrained by natural rules, and elements that accumulate or grow over time. Claude is told to consider these when turning its written aesthetic philosophy into p5.js code. Both sets are suggestions from the algorithmic-art skill in Anthropic's anthropics/skills repository.